**The 128-character limit on MCP tool names**

The 128-character limit applies to the full name of a Model Context Protocol (MCP) tool in Claude Code, which has a form such as `mcp__<server>__<tool>`. A tool whose full name is longer is left out of the tools Claude Code sends to Claude. The Claude API rejects any request that includes such a tool, so omitting it keeps the server's other tools working. To see a full name and check its length, run `/mcp` in the session and select the tool.